**When to look at gateway tool names again**

Two silent failures make a repeat check worthwhile for Claude Managed Agents on Amazon Bedrock, a beta feature. In one, a tool intended to be off remains enabled. In the other, which occurs under `auto` or `always_allow`, a call intended to wait for a person goes ahead unapproved. Both follow from a per-tool entry whose name matches no tool, and no error flags it. The trigger for rechecking is any change to the AgentCore Gateway's targets or tools: compare the gateway's tool list with the names in the MCP toolset's `configs` (`Configs` in C# and Go).